Claude's market overview looks polished, and Yusuf, a junior analyst, can't say why he hesitates to forward it. His only test so far has been whether the text reads well.

The Discern step of the Description-Discernment loop, part of the AI Fluency Framework on Claude Academy, gives him three separate evaluations. Product Discernment evaluates the output itself, so Yusuf examines the overview against what he asked for. Process Discernment assesses how Claude approached the task, so he looks at whether it followed the comparison method he requested. Performance Discernment considers whether Claude's behavior is most helpful for what he needs, for example whether it was supportive when he wanted to be challenged. Checking each one in turn lets him name the problem, and the findings feed the loop's next step, Refine.